**Our architecture review says AWS has to be the sole data processor for our Claude inference. Does paying through AWS Marketplace with Claude Platform on AWS get us there?**

It doesn't. Paying through AWS changes who invoices you, while the inference data still goes to Anthropic. Claude Platform on AWS is operated by Anthropic, which acts as data processor for inference inputs and outputs. AWS handles authentication, IAM access control and billing, and processes billing and identity metadata.

The offering that fits your requirement is Claude in Amazon Bedrock (`bedrock-mantle`). AWS runs that stack and is the data processor there. It serves the Messages API at `/anthropic/v1/messages`. Expect one trade-off: features arrive on the Amazon Bedrock release schedule, whereas Claude Platform on AWS typically gets them the same day as the Claude API.